`inferenceBedrockServiceTier` is an enum key in Claude Desktop on 3P (third-party inference) with Amazon Bedrock, available since version 1.5186.0. It accepts one of two values, `flex` or `priority`, and the app sends the chosen value as the `X-Amzn-Bedrock-Service-Tier` header. For on-demand use, the administrator leaves the key unset. In the in-app configuration window it corresponds to the optional **Bedrock service tier** field.